**Identity and access in Claude for Government**

Identity and access is the Claude for Government page where tenant administrators connect the deployment to their agency's identity provider. On it they verify email domains, connect single sign-on and SCIM, and write routing rules, which decide the organization each person is placed in. A tenant can hold several organizations, but these settings are not repeated for each one: an administrator configures them once, and every organization in the tenant shares them.